`SessionToolRunner` is an SDK helper that the Sentry autofix quickstart (anthropics/claude-quickstarts) offers as a replacement for the hand-written loop in its `drive()` function, which follows a Managed Agents session's events. It is called like this:

```ts
client.beta.sessions.events.toolRunner(sessionId, {tools})
```

It reconnects dropped streams. According to the quickstart's CLAUDE.md, it does not report `budget_reached` or `retries_exhausted` stops, and it does not report the agent's final message. Those gaps are the reason the quickstart reads the event stream itself.